The first Anthropic Ruby SDK was built by the GitHub user @alexrudall, who also gave feedback to the current project and donated a Ruby gem name to it. That donated name is `anthropic`, the one that developers now write in a Gemfile to install the Anthropic SDK for Ruby and call the Claude API from their applications.